**Adding `code_execution` to a Messages call: data handling status**

*Which data handling options apply when my `/v1/messages` request lists the `code_execution` tool?*

Two are ruled out. A `/v1/messages` request that includes Claude's `code_execution` tool is not eligible for zero data retention (ZDR), and it is not eligible for HIPAA either. The tool lets Claude run Bash commands and work with files in a sandboxed container on the server side, and the data in that container is retained for up to 30 days. A request is in this category when its tool list has an entry like this Python example:

```python
tools=[{"type": "code_execution_20250825", "name": "code_execution"}]
```